**`/model` as a way around 529 errors**

`/model` is the Claude Code command for switching models, and it is one way to keep working through `API Error: Repeated 529 Overloaded errors`, the message shown when the API is temporarily at capacity. Switching helps because capacity is tracked per model. The other steps are to check status.claude.com, or the provider status page named in the message, for capacity notices, and to try again in a few minutes.